`docker-compose.yaml` and the `config/` directory are the parts of a Docker Compose MCP tunnel deployment that contain no secrets. On Claude Platform, where MCP tunnels are a research preview, this makes their removal optional when a tunnel is decommissioned. An operator who expects to re-provision can leave both in place. One who is finished with the deployment can delete them together with `data/`, the directory that does hold private keys and certificates and that the teardown removes.